A museum audio-guide company wants every Claude request on Amazon Bedrock (`bedrock-runtime`) tied to the museum whose visitor asked the question. Its backend uses Bedrock's `Converse` API, and the developer isn't sure where in the body the museum's identifier should sit.

That identifier is a user profile ID, which attributes a request to an end customer. With `Converse`, it goes inside the body's `additionalModelRequestFields` object:

```json
{
  "additionalModelRequestFields": {
    "user_profile_id": "uprof_011CZkZCu8hGbp5mYRQgUmz9"
  }
}
```

Only that part of the body is shown. `InvokeModel` has a different rule: there, `user_profile_id` is a top-level field. Both operations can carry the ID when streaming. A header is no substitute, since Bedrock doesn't read `anthropic-user-profile-id`. Requests to Claude Opus 4.1 should omit the ID, because including it can produce a `400`.